**How do I get check-gateway to send our vault credential too? Our ticketing MCP server won't list tools without it.**

The command doesn't do that. `cma-server check-gateway`, the self-hosted Claude Managed Agents tool that sends agent tokens to an MCP gateway, never includes a vault credential. Against a receiver that needs the credential to list tools, every run fails. Test your ticketing server in a Managed Agents session instead.

One gap remains after that test. Neither the command nor a session shows that the receiver rejects a vault credential that arrives without an agent token, the short-lived JWT that names the agent. Ask the owner of the receiver to confirm that it refuses such requests.